A hash or an integer produced by a Ruby tool is encoded as a string before the Claude API's tool runner (beta) passes it to Claude. `JSON.generate({...})` covers the hash, and `.to_s` covers the integer. The arguments Claude chose are available as methods on the object passed in, so fields `a` and `b` are `input.a` and `input.b`. In the Ruby SDK all of this happens in `Anthropic::BaseTool#call(input)`. `CalculateSumInput` below is the schema class declaring both fields.

```ruby
class CalculateSum < Anthropic::BaseTool
  doc "Add two numbers together"
  input_schema CalculateSumInput

  def call(input)
    (input.a + input.b).to_s
  end
end
```